**A 400 error when asking Claude for both cited and schema-constrained output**

A Claude API request fails with a 400 error when it asks for citations and structured outputs at once. One user-provided `document` or `search_result` block with citations turned on is enough to trigger the conflict. The cause lies in the response shape: cited answers interleave citation blocks with text, which clashes with strict JSON schema constraints. The parameter to look for in the failing request is `output_config.format`, or its deprecated counterpart `output_format`, since either one cannot be sent alongside citations.